The load balancer at a cinema chain pings a status page on the showtimes server every few seconds, with no credentials. A small experimental tool server without any sign-in shares that port too. Now the showtimes tools are being made reachable from Claude.

An MCP tunnel in Claude Enterprise forwards requests along routes, and a route exposes each path on its internal host and port. Routing to the showtimes port would therefore expose the status page and the experimental server as well.

Endpoints that have to work unauthenticated, such as health checks, metrics, or an MCP server with no sign-in, belong on a port that has no route. The developer moves both to a second port, creates no route for it, and requires authentication on each path left on the routed port. Only OAuth metadata, token, and registration endpoints may remain open there.